**Is there anything from Anthropic that teaches researchers how to use AI properly, rather than a pile of prompt tips?**

Yes. Claude Academy offers a course called AI Fluency for Scientists, which is currently in beta. It is a structured program, and its purpose is to teach you to approach your scientific work in an AI-fluent way. The material moves through six sections: laying the groundwork, giving AI the context and goals it needs, building good habits, working agentically, finding the edge of Claude's evolving capabilities, and setting benchmarks for the progress that matters to you. Most of the lessons are hands-on exercises that you do in Claude.